**The lighter of two ways to get Zoom meeting media**

Raw audio, video and share are available through the full SDK at a higher resource cost, which is how the Zoom plugin's comparison describes the Meeting SDK bot. The same table in Anthropic's knowledge-work-plugins repository gives "Lower (WebSocket only)" for the other approach, which delivers five kinds of media over WebSocket: audio, video, text, share and chat. That lighter option is the RTMS bot, built on Zoom's Real-Time Media Streams.